**Comparable company analysis as a Claude skill**

A comparable company analysis, or "comp", sets a group of peer companies side by side so that each can be judged against the others. The comps-analysis skill, shipped in the market-researcher agent plugin of Anthropic's GitHub repository anthropics/financial-services, teaches Claude to build these analyses to an institutional standard. It combines operating metrics, valuation multiples and statistical benchmarking, and the result is a structured Excel or spreadsheet file for peer comparison.

The skill's own description lists six uses that it suits: valuing public companies for M&A or investment analysis, benchmarking performance against industry peers, pricing IPOs or funding rounds, identifying over- or under-valued outliers, supporting investment committee presentations and creating sector overview reports. It also names five cases for which it is not ideal: private companies without comparable public peers, highly diversified conglomerates, distressed or bankrupt companies, pre-revenue startups and companies with unique business models.

Its philosophy is stated in one line: "Build the right structure first, then let the data tell the story." In practice, Claude is told to begin with headers that force strategic thinking about what matters, then enter clean data, build transparent formulas and let the statistics emerge automatically. The skill holds that someone who did not build the comp should be able to read it immediately.

Structure does not mean a fixed layout. The skill's core principle keeps three template principles constant, namely clear structure, statistical rigor and transparent formulas, while execution varies with context. The stated goal is "institutional-quality analysis, not institutional-looking templates", and examples or explicit preferences supplied by the user always take precedence over the skill's defaults.